The Zoom Video SDK Unity wrapper is versioned independently of the native SDKs, according to the Unity versioning and compatibility reference in the partner-built Zoom plugin for Claude (anthropics/knowledge-work-plugins repository). The native streams that the reference names are those for Android, iOS and macOS. Its compatibility note reads: "Unity wrapper versioning is independent from native Android/iOS/macOS SDK streams." The wrapper package that the reference records is `unity-zoom-video-sdk-0.0.2-beta.zip`.